**Two ways to move a Claude Code session: a comparison**

Switching between desktop, mobile and the command-line interface (CLI) was one of the Claude Code improvements that Anthropic announced on February 20, 2026. The same release brought previews of running apps, automatic code review, and auto-fix and merge for pull requests (PRs) to Claude Code on desktop. Anthropic said that together these updates help close the development loop, letting people write code and merge PRs in one place with less time lost to the toil around code.

The release described two handoffs, and they differ in starting point, trigger and destination.

| | CLI to desktop | Desktop to cloud |
|---|---|---|
| Starting point | A session started from Claude Code in the CLI | A local desktop app session |
| Trigger | The `/desktop` command | The "Continue with Claude Code on the web" button |
| Result | The full session context comes into the desktop app | The session moves to the cloud |
| Where work continues | The desktop app | The web, or a phone with the Claude mobile app |

The first handoff is typed inside the CLI session:

```
/desktop
```

The second is a button. It suits a task that begins at a computer and needs to continue in a browser or on a phone.

Both handoffs, along with the preview, review and PR monitoring features, were made available to all users on the announcement date. Anthropic directed users to update or download Claude Code on desktop to get started.